A build engineer runs long test suites in the background from Claude Code. Months ago he added a line to his shell profile to control how much of their output was retained. After updating, he changes the number several times and sees no difference at all.

The line in question sets `TASK_MAX_OUTPUT_LENGTH`, and that variable was removed in Claude Code v2.1.277. It is now a no-op, meaning that setting it does nothing. It used to set the maximum number of characters of a background task's output that the `TaskOutput` tool kept, and `TaskOutput` was removed in the same version, leaving the variable with nothing to size.

On v2.1.277 and later, Claude reads a background task's output file with the `Read` tool instead. The engineer can delete the `export TASK_MAX_OUTPUT_LENGTH` line from his profile and ask Claude to read the task's output file when he wants the test results.